**Who has access to a project: the collaborator model in the Claude Compliance API**

Access to a Claude project can be granted to one person or to many people at once. The Claude Compliance API reports these grants through its List project collaborators endpoint, `GET /v1/compliance/apps/projects/{project_id}/collaborators`, which lists the users, groups and organization-wide grants on a project. The unit of the list is the active role assignment: one entry stands for one assignment.

The party that receives a grant is called a principal. Principals arrive in the response's `data` array as a discriminated union, meaning that a single field, `type`, tells the reader which shape an entry has. It takes four values:

| `type` | Principal |
|---|---|
| `"user"` | an individual user |
| `"group"` | an RBAC (role-based access control) group |
| `"organization"` | the whole organization |
| `"organization_role"` | all holders of a specific organization-level role |

Three fields are common to all four shapes. Besides `type`, each entry has `granted_at`, the RFC 3339 timestamp of when access was granted, and `role`, the role on the project, which is `"admin"`, `"editor"`, `"owner"` or `"viewer"`.

The last two types have similar names but different reach. An `"organization"` entry grants access to an entire organization and identifies it by `organization_uuid`. An `"organization_role"` entry covers the organization members who hold one particular org-level role, and the field `organization_role` names that role. Such an entry therefore mentions two roles: `organization_role` says who receives the grant, and `role` says what they were granted on the project.